`--allow-real-servers` and `--mocks off` are the `claude plugin eval` flags in Claude Code (v2.1.269 or later) that start a plugin's real MCP servers. The first starts servers with no mock files; the second starts all of them. Starting a server is half the job, since its tools must also be granted by name as `mcp__plugin_<plugin>_<server>__<tool>`.

```bash
claude plugin eval . --allow-real-servers --allow-tools "mcp__plugin_my-plugin_github__*"
```

Real server processes run as you, outside the run's sandbox.